# Questions and answers on judgment calls in the early reachability audit

These answers describe the early reachability audit, stage 2 of the attack-surface-analysis skill in the Claude Security plugin for Claude Code. The audit looks for code reachable before authentication, without victim interaction, or before the protocol state transition that should gate it.

**What is a missing state guard?**
It is one of the state-ordering gaps the audit checks for. The term applies when a message handler is dispatchable in states where that message is not valid and no code checks the state.

**A server accepts a second hello. Is that automatically a finding?**
No. A repeated hello, renegotiation, or re-keying is a gap only where the protocol forbids the repetition. The category, "out-of-order and repeated transitions", covers transition messages accepted in a forbidden order and transitions accepted again when the required ordering permits them only once. In the repeated case, code that was supposed to run once is re-entered.

**Does code running early imply that the developer made a mistake?**
The skill says that early reachability is often deliberate and necessary. Claude is told to separate deliberate cases from accidental ones with recorded evidence, never by assumption.

**What happens when the evidence does not settle intent?**
Where the evidence is genuinely ambiguous, the instruction is to classify the item as unknown and ask the user.

**Will the audit file a vulnerability report or contact a project's maintainers?**
The skill tells Claude to stop before it publishes or reports anything. Vulnerability reports, public patches, and maintainer contact are the user's to handle. Claude leaves the inventory and the findings for the user.